After a rough week in the markets, a client asks her advisor how a sharp shock might hit the portfolio. He turns to Risk & Scenario Analysis in the drift-analysis template of the portfolio-rebalance-review skill, from Anthropic's Claude for Financial Advisors plugin. It has three parts, each omitted on its own when that analytics read did not happen.

Stress test impact addresses her question. Scenarios are listed worst first, each as a fraction and in currency, as hypothetical shocks on current holdings and not a forecast. Volatility and risk drivers gives relative risk as the active leg the analytics platform returned, never as two volatilities subtracted. Allocation vs. closest model gives the platform's nearest match with its name, equity split, risk profile and link. That match is not a judgment that the household's split is right.